**Q: I'm writing my first variant manifest for the claude-for-manufacturing plugin. For the part that says what we changed between designs, I can just list the parameter names as strings, can't I?**

No, names alone do not meet the contract. In the header of the variant manifest, which `trade-study-report` consumes in Anthropic's claude-for-manufacturing plugin, `parameters_varied` is a required list of objects. Each object gives the parameter's name, its unit, its range, and either a step or a sampling strategy.

The contract's worked example varies wall thickness from 3.0 to 5.0 mm in steps of 0.5, and rib count from 2 to 4 in steps of 1:

```yaml
parameters_varied:
  - { name: wall_thickness, unit: mm, range: [3.0, 5.0], step: 0.5 }
  - { name: rib_count, unit: count, range: [2, 4], step: 1 }
```